**Q: Skills work fine for most of our Claude Enterprise teams, but finance says the research summarizer skill they want isn't available. How can one skill be missing when Skills is enabled?**

Look at the capability that the skill depends on. What a skill can do when it runs is tied to capabilities: some skills run code, some search the web, and some read files. A skill only runs when the capability it needs is on. If that capability is switched off organization-wide, the skill won't be available at all, which would explain a missing research summarizer. When you enable a capability, check both toggles together: the capability itself, and the skills your teams will rely on that need it.